# Design note: fallback credit across cloud platforms

**Context.** Our service calls Claude through more than one platform. When a model refuses a request, we retry on another model and send the credit token from the refusal. This is fallback credit, which bills the retry at cache read prices. It is a beta feature behind the header `fallback-credit-2026-07-01`.

**Platform coverage.** The feature has beta status on each of these:

| Platform | Note |
|---|---|
| Claude API | |
| Amazon Bedrock | Token bound to caller identity |
| Amazon Bedrock (bedrock-runtime) | Token bound to caller identity |
| Claude Platform on AWS | |
| Claude Models on Google Cloud (Anthropic managed) | |
| Claude Models on Google Cloud (Google managed) | Token bound to caller identity |
| Microsoft Foundry | |

**Identity.** Amazon Bedrock and the Google managed offering have no workspaces, so there the token is tied to the identity of the caller. Our retries on those platforms run under the same caller identity that received the refusal.

**Model coverage.** The supported list consists of claude-sonnet-5-5, claude-sonnet-5-6, claude-opus-5, claude-opus-5-5, claude-opus-5-6, claude-fable-5, claude-fable-5-1, claude-fable-5-2, claude-mythos-5-1 and claude-mythos-5-2.

**Handling a missing flag.** Our first retry continues the partial response. Whether to try this depends on `stop_details.fallback_has_prefill_claim`, which some cloud platforms can leave out. A plain truthiness test would treat an absent flag as a no and skip the continuation. We skip it only when the value is explicitly `false`, which in the Python SDK looks like this:

```python
details = response.stop_details
should_continue = details.fallback_has_prefill_claim is not False
```